**Q: I assumed the Claude Cookbook moderation pipeline uses Opus for everything. Doesn't it?**

No. The pipeline in "Content policy enforcement with Claude" has two Claude stages and picks a model for each by how often it runs. Extraction, the Python function `pipeline.extract_fields`, pulls typed fields out of a submission with one Claude call per piece of content. That call scales with your volume, so it uses Sonnet. Policy compilation, which turns the written policy into JSON rules, happens only once per policy change, so it uses Opus. The verdict itself uses neither model: a rule engine evaluates the extracted fields against the rules without calling Claude.